`%LOCALAPPDATA%\Microsoft\Office\16.0\Wef\<guid>\…` is the Windows cache for Office add-ins deployed centrally through Admin Center. Its entries are stored under opaque hashes, not by add-in ID. Microsoft's warning that "deleting individual manifest files can cause all add-ins to stop loading" applies to this cache, not to sideloaded entries, whose deletion by ID the claude-for-msft-365-install `debug` command calls safe. The plugin's `clear-addin-cache` scripts deliberately leave the cache alone, and the command prefers waiting out the service TTL or redeploying with a fresh `<Id>` over deleting it by hand.